While updating an onboarding guide for new hires, a technical writer at a software consultancy reached the paragraph that lists the account levels a client can hold when calling Claude from code. She needed the current names and the current count. As of June 26, 2026, the Claude API has three usage tiers, and Anthropic named them Start, Build, and Scale. That is fewer tiers than existed before, so an older list in her guide is out of date and should be replaced with those three names. Anthropic announced the reduction together with higher API rate limits, the caps on API use that apply at each tier. For clients who ask which of the three they are on, her guide can point to the Claude Console, which shows an organization's tier and current limits.